**New to Claude Code here. I've been writing CLAUDE.md like a README. Is that how experienced users treat it?**

Twilio's Michael Carpenter advises against it. For anyone starting a serious Claude Code project, he says CLAUDE.md, the instruction file that loads into context each session, is "your project's constitution, not a README." He suggests writing it as if you're onboarding a brilliant colleague who forgets everything between sessions, adding "Because you are." His warning is that any instruction left out of CLAUDE.md will be forgotten tomorrow. The advice comes from building the Feature Factory, a self-learning development system, solo with Claude Code as a product manager.